**Why every applicant gets a reply: the hiring-screener skill's reasoning**

Anthropic's Small Business plugin, published in the GitHub repository anthropics/knowledge-work-plugins, includes a skill called hiring-screener. Its reference on candidate communications opens with one rule: everyone who applied hears back. The messages are drafted in the business owner's voice and are sent only with the owner's approval.

The skill frames this as reputation management for a small business, not courtesy. A candidate who never heard back tells people, and in a trade in a mid-size town that talk reaches the very person the owner wants to hire next year. Replying also costs little, since three drafted messages (an invite, a hold and a decline) cover the whole field.

Several of the skill's other instructions concern how the business comes across:

- **Voice.** Claude is told to read the shared voice profile before drafting. A hiring email from a four-truck company that sounds like a corporate HR department reads as fake, and candidates notice.
- **Speed.** "Fast beats gentle." By the skill's account, two weeks of silence costs far more goodwill than a clear no on day three, so declines go out as soon as the decision is real.
- **Truth.** Writing "We went with someone with more experience" when that did not happen is a lie the candidate may be able to check, and the kind that circulates. A true, specific reason is worth giving when it is genuinely useful and factual, such as a missing certification paired with an invitation to write again after earning it. That is honest, actionable and keeps a good person available.

Speed does not remove the owner's review. Every message and every calendar invite is shown before it sends, with no exceptions and no batching past the owner's eyes. Grouping the messages with counts makes approving forty of them one decision instead of forty.